At a bike-rental shop, the counter app is written in C#, and the owner wants Claude to answer "how many e-bikes are left?" by running the shop's own counting code. The tool runner, a beta helper in the Claude API's C# SDK, executes tools when Claude calls them and handles the request/response cycle.

Each tool is a `BetaRunnableTool` with three parts. `Name` identifies it. `Definition` is a `BetaTool` holding `Name`, `Description` and `InputSchema`. `Run` is the delegate executed when Claude calls the tool.

```csharp
var countBikes = new BetaRunnableTool
{
    Name = "count_bikes",
    Definition = new BetaTool
    {
        Name = "count_bikes",
        Description = "Count available bikes of a given type.",
        InputSchema = new InputSchema
        {
            Properties = new Dictionary<string, JsonElement>
            {
                ["bike_type"] = JsonSerializer.SerializeToElement(new { type = "string" }),
            },
            Required = ["bike_type"],
        },
    },
    Run = (toolUse, _) =>
        Task.FromResult<BetaToolResultBlockParamContent>("4"),
};
```

The placeholder `"4"` stands where the real count goes.